Up to 7,269 tokens of overshoot appeared when Anthropic ran Claude Haiku 5.5 conversations with 10,000-token user turns on October 21, 2026. A single large turn can carry a prompt from below the configured threshold to well above it, and summarizing starts only at the first request that has reached it. That request's prompt, with 44 more tokens, was the input for the summary. The trigger of Messages API compaction at a token threshold is therefore not a cap on the summary's prompt size.